"We update our dependencies often, so why are we still on the old API version?" The question comes from a developer on a school-lunch ordering service who wants to adopt Claude API version `2026-10-21`. The service uses Anthropic's Ruby SDK and has taken every update within the same major version.

Those updates leave the default where it was. Each major version of an Anthropic client SDK sends exactly one API version by default, so the major number decides which API version the requests use. Staying inside a major version keeps the default unchanged.

To move to a newer API version such as `2026-10-21`, the team upgrades the `anthropic` gem to a new major version. The same link between SDK major version and default API version holds for all of Anthropic's client SDKs, so a sister service in Python or C# would move the same way.